**Protected flags and structured tags for Agent Skills compaction**

Protected flags and structured tags are two common ways to keep Agent Skills content safe from context compaction, the truncating or summarizing of older messages when the context window fills up. In the first approach, the agent flags skill tool outputs as protected so that the pruning algorithm skips them. In the second, the agent relies on the identifying tags wrapped around an activated skill, for example `<skill_content name="pdf-processing">`, to recognize skill content and preserve it during compaction.